A 6-hour cap on autonomous running before reauthentication, no memory stores on self-hosted environments, and worker authentication through AWS (IAM SigV4 or an AWS Console API key): these are the three departures from first-party behavior that an agent builder meets on Claude Platform on AWS. They apply to sessions and self-hosted workers of Claude Managed Agents. The component list itself is broad, covering webhooks, credential vaults, multiagent orchestration, scheduled deployments, memory stores, self-hosted sandboxes, environments, agents and sessions.